**Q: Two different search refusals showed up in my Claude Code session today, one mentioning Read deny rules and one with EACCES. Are they the same problem?**

They have separate causes. `a path one of its Read deny rules is written through changed while the search was being prepared. Retry.` means a `Read` deny rule that applies to the search names a path running through a symlink, and that link changed while Claude Code was setting the search up. `it could not be opened (EACCES) — it is unreadable, or is being replaced concurrently.` means the search root exists but Claude Code failed to open it. The code in parentheses, `EACCES` here, is the error the operating system returned. In both cases the search doesn't run and Claude gets the refusal as its tool result.